**Twelve teams in one list of approvers**

Ifeoma coordinates releases for a bank's web portal, where any of twelve teams may sign off on shared components. She listed all twelve as approvers, and her rules file was refused.

Claude Approvals allows 10 teams in one list, and spreading them over several sets within one `seats` key (who has to approve) doesn't help, since the 10 counts across all those sets. A policy file that exceeds any of these counts is refused:

| What | Limit |
| :- | :- |
| `seats` as a number, or a set's `count` | 16 |
| Sets in one `seats` | 8 |
| Sets under `resolution` | 16 |
| Teams in one list, or in all the sets of one `seats` | 10 |
| Names under one `use` | 8 |
| Custom classifiers that a file names | 16 |
| Different classifier runs that a file asks for | 32 |

Ifeoma needs to name 10 teams or fewer there.